**Extra provider setup for risk detection on Google Cloud or Foundry?**

*I've deployed self-hosted Claude Managed Agents before. One environment uses Claude Models on Google Cloud (Google managed), another uses Microsoft Foundry. Is anything provider-specific needed for risk detection?*

Each has one item. For Claude Models on Google Cloud (Google managed), edit the organization policy `constraints/vertexai.allowedPartnerModelFeatures` so that it allows this value:

```
publishers/anthropic/models/claude-haiku-5-5:structured_outputs
```

For Microsoft Foundry, compare your deployment's name with the model ID. If the two differ, you need to map the model ID. That step is tied to the mismatch, so it concerns only deployments named something other than the model ID.

Both providers are supported for risk detection, the feature that checks the sessions of selected agents and flags risky ones.